`ackReaction` is a delivery setting in the Telegram plugin for Claude Code that makes the bot react to inbound messages on receipt. Telegram accepts only a fixed whitelist of reaction emoji, which includes 👍, 🔥, 🎉 and 👀, and any emoji outside that list is silently ignored. The first command below sets the reaction, and the second disables it with an empty string:

```
/telegram:access set ackReaction 👀
/telegram:access set ackReaction ""
```